**Q: In `k12-lesson-plan-creation` science lessons for grades 6–8, the class model carries over from lesson to lesson, correct?**

Correct. Anthropic's skill treats model revision in this band as cumulative, and its science reference lists that as a non-negotiable. In the 5–10 minute Model Revision phase, students revise the explanatory model, individual and/or class consensus, to reflect new understanding. Two questions guide the work: "What does the model now explain that it couldn't before? What does it still not explain?" By the end of the unit, the class consensus model should visibly show the progression of understanding across lessons.